Seeing `user_profile_billing_not_authorized` moments after linking a customer can be a matter of timing. In Linked billing (Claude Platform OAuth, beta), the connection between a customer's Claude organization and your user profile can take about 10 seconds to work after the code exchange. When your first customer-billed Claude API request gets this refusal within those 10 seconds, let them pass and send the request again. A refusal that remains afterward needs troubleshooting.